**Claude can read a folder but its edits are refused**

At a game studio, a developer asks Claude in Claude Desktop's Code tab to update files in the shared `assets` folder. Claude reads them, but every edit is refused. The administrator had listed that folder as read-only in the app's policy.

That list is the `allowedWorkspaceFolders` setting, in which a folder has a `mode`. Claude Desktop v18.19841.1 (2026-12-01) changed it so that the app refuses changes by Claude's file tools to a folder whose `mode` is `ro`. The rule holds where Claude Code managed settings apply, either on the computer or on a Linux or macOS SSH host.

If the studio wants the folder left unchanged by Claude's file tools, `ro` is correct. To let Claude edit it, the administrator sets the folder's `mode` to `rw`.